Prompt caching does not help Claude API subagents that are all launched at the same moment with the same long context, such as a shared document. Prompt caching avoids reprocessing a repeated prefix, but the cache entry is not ready until the first response begins, so each simultaneous subagent request reads the document uncached. There are two fixes. Pre-warm the shared context so the entry exists before the subagents go out, or send one subagent first and start the others once its reply begins streaming.